**I believe the Hooks dialog in Claude Code's VS Code extension lets me edit any hook, including ones that come from plugins. Is that so?**

Not all of them. The Hooks dialog was added to the VS Code extension's command menu in Claude Code 2.1.269. It is for viewing hooks, and for adding, editing or removing them in three places: user settings, project settings and local settings. Three other kinds stay read-only in the dialog: managed hooks, plugin hooks and session hooks. A hook that comes from a plugin therefore can't be edited or removed there, while a hook in your project settings can be.